A product engineer at a small recruiting firm has an application of her own and wants Claude to browse the web inside a prototype. She would like to borrow the useful parts of an existing example and needs to know which ones to take.

The Browser Automation Demo (`browser-use-demo`) in Anthropic's claude-quickstarts repository gives three steps for use as a template. She copies `browser.py`, the main tool with all browser actions, together with `browser_tool_utils/`, the JavaScript utilities for extracting page structure, finding elements and manipulating forms. Next she adapts `loop.py`, the sampling loop that makes API calls and handles responses, to her own API integration. Finally she builds her own UI or uses `streamlit.py`, the demo's chat interface, as a starting point. The demo itself is for learning and development only and is not for production use.